To ask Claude a question from C#, describe the request in a typed object and await the reply. The question goes into a `UserMessageParam`, the model is chosen with `Model.ClaudeOpus5_6`, and `MaxTokens` takes the value 1000. These three settings are properties of `MessageCreateParams`. The Anthropic C# SDK delivers that object to the Claude API through `client.Messages.Create`, called on a client built with `new AnthropicClient()`:

```csharp
using Anthropic;
using Anthropic.Models.Messages;

var client = new AnthropicClient();
var message = await client.Messages.Create(new MessageCreateParams
{
    Model = Model.ClaudeOpus5_6,
    MaxTokens = 1000,
    Messages = [new UserMessageParam { Content = "Name three renewable energy sources." }],
});
```